**Provisioning AWS for direct Bedrock access from Office**

Direct access to AWS Bedrock from the Claude Office add-in rests on three pieces in the AWS account: an identity provider for the organization's Microsoft Entra tenant, a role to assume, and permission to invoke models. Each piece takes one `aws iam` command. The provider, whose issuer is `login.microsoftonline.com/<TENANT_ID>/v2.0`, comes from `create-open-id-connect-provider`. The role, `ClaudeBedrockAccess`, comes from `create-role`, and its `BedrockInvoke` policy is written by `put-role-policy`. All three commands belong to the Bedrock path of the setup wizard in the claude-for-msft-365-install plugin.